"Don't wipe anything yet, we may want to examine those keys," the security lead at an e-book distributor tells the engineer who is cleaning up a breached link between Claude and the catalog server. The engineer also knows about copies sitting in old backups.

The response to a compromised MCP tunnel in Claude Enterprise allows for both concerns. If your security team needs evidence, put one copy of the stored credentials in encrypted offline storage before you delete anything, and keep it.

Everything else goes. What you delete includes your own certificate authority (CA), if you deployed one, and every other backup. Timing matters for the backups: delete them when no install uses the CA. The evidence copy survives that last step too. Deleting the rest keeps a new install from using the old CA again.